## Letting the model attach files to a web page

To let a model attach local files or Files API documents while browsing with the Anthropic TypeScript SDK, the driver class needs its own implementation of the upload member, and the constructor needs a switch in `configs`, a `confirm` function and a `filePolicy`. The policy names the upload directories (`uploadRoots`), the attachable Files API document IDs (`uploadDocumentIds`) and the download directory (`downloadDir`). Together these activate `file_upload` in the beta `browser_toolset_20260801`.

```ts
import { BetaNodeFilePolicy } from '@anthropic-ai/sdk/helpers/beta/toolsets/node';

const filePolicy = new BetaNodeFilePolicy({
  uploadRoots: ['/task/uploads'],
  uploadDocumentIds: ['file_011CNha8iCJcU1wXNR6q4V8w'],
  downloadDir: '/task/downloads',
});

// MyBrowser is your driver class
const browser = new MyBrowser(backend, {
  configs: { file_upload: { enabled: true } },
  confirm,
  filePolicy,
});
```